WSLg is a requirement for Claude Code voice dictation (speaking prompts after enabling `/voice`) whenever Claude Code runs in WSL. It is included with WSL2 when WSL2 is installed from the Microsoft Store on Windows 10 or 11. Where WSLg is not available, as on WSL1, the alternative is to run Claude Code in native Windows instead of inside WSL.